**Where does shell isolation come from in self-hosted Claude Managed Agents? Is it a worker setting?**

It comes from the worker's surroundings. The worker, which runs the agent's shell and file tools, doesn't isolate the `bash` shell itself. That shell runs with the worker process's permissions and network access, so the boundary is whatever the worker runs in.

Two setups supply that boundary per session. The Docker Compose stack starts each session's worker in a container of its own, and the `cma-sandboxes` Helm chart starts each session's worker in a pod of its own. If you use neither and launch a worker yourself, providing isolation is your job: use a disposable container or VM with nothing valuable in it.